**Why not keep asking until the agent answers?**

Repeating a request for an update indefinitely carries a risk. Each request lands right behind tool results, and Claude Sonnet 5.5 can interpret frequent text in that position as a prompt injection instead of a legitimate instruction. An agent loop that sends turn-scoped system messages (beta instructions lasting until the next user message) should therefore give up after two or three if the turn still produces nothing visible. That limit is the cap on reminders in Anthropic's quiet-agent pattern for the Claude API.